**Reviewing a PR for our Idira SWA service and the Python client has no arguments at all. Did the author forget the credentials?**

Nothing is missing if the service uses the spiffe-helper setup for Workload Identity Federation. There, the Anthropic Python SDK is configured through the environment:

```python
import anthropic

client = anthropic.Anthropic()
```

The client takes its IDs from `ANTHROPIC_FEDERATION_RULE_ID`, `ANTHROPIC_ORGANIZATION_ID`, `ANTHROPIC_SERVICE_ACCOUNT_ID`, and `ANTHROPIC_WORKSPACE_ID`. It reads the JWT-SVID, the short-lived identity token issued by Idira Secure Workload Access (SWA), from the path in `ANTHROPIC_IDENTITY_TOKEN_FILE`. spiffe-helper replaces that file before the token expires, and the SDK rereads it every time it needs a new access token. Review the deployment's environment variables to see which rule and service account apply.